**Prompt caching and compaction together: pick one?**

*Q: A teammate says prompt caching and automatic compaction don't mix on the Claude API. True?*

They work well together. With threshold compaction (beta, `compact-2026-01-12`), the marker `"cache_control": {"type": "ephemeral"}` has two useful positions. Placed on the `compaction` block inside the `assistant` message, it caches the summary of the earlier conversation:

```json
{
  "role": "assistant",
  "content": [
    {
      "type": "compaction",
      "content": "[summary text]",
      "cache_control": { "type": "ephemeral" }
    },
    { "type": "text", "text": "Based on our conversation..." }
  ]
}
```

Placed at the end of your system prompt, it caches the system prompt separately from the conversation. That second breakpoint lets the system prompt keep being read from cache when a new summary is written.